**Glossary: terms in threshold compaction for the Claude Messages API**

**Threshold compaction.** A beta feature (header `compact-2026-01-12`) in which the API summarizes older context partway through a request once input tokens reach a set trigger. It is enabled by a `compact_20260112` edit in `context_management.edits`.

**`compaction` block.** The content block that carries the summary in its `content` field (`Content` in the C# and Go SDKs).

**Default summarization prompt.** The prompt used when the edit has no `instructions`. Its wording varies by model, but every version asks for a summary inside `<summary></summary>` tags with the information needed to continue the task in a future context window. One version explains that the raw history may not be accessible and will be replaced by the summary, and it asks for the state, next steps and learnings.

**`pause_after_compaction`.** A boolean on the edit, `false` unless set. At `true`, the API stops once the summary is generated instead of continuing with the response. The pause lets an application add content first, such as recent messages worth preserving or specific instruction-oriented messages.

**Empty compaction block.** A block returned at a pause with no summary in it, because the API wrote none or safeguards blocked it. The application must then keep its original messages when it continues. Emptiness looks different in each language:

| Format or SDK | Empty value |
| --- | --- |
| JSON | `null` |
| Python | `None` |
| Ruby | `nil` |
| Java | `Optional.empty()` |
| Go | `""` |

**`refusal`.** The stop reason when safeguards block the summary. Other pauses report `compaction`.

**`stop_details`.** The response field that accompanies a `refusal` and gives the policy category, if there is one. The Java and PHP SDKs call it `stopDetails`, and the C# and Go SDKs call it `StopDetails`.